**Widening a Claude Tag credential's reach requires its secret**

Have the secret on hand before you update a Bundle credential so that it matches more requests, or before you change another field of its `auth`. The Claude Tag API (beta, Claude Enterprise organizations only) refuses such an update if the secret is missing. Repeating the update with the secret placed in `auth`, named `Auth` in C# and Go, fixes it. The refusal has status `400`, and `error.details.error_code` holds `credential_auth_required`.